John Albert, an Anthropic business development rep, ended his list of tips for teams getting started with Claude by naming what he considers his best advice: "Just start experimenting." He explained it in the same August 7, 2026 article with the view that "The more context and tools you give it, the more you can get done," where "it" refers to Claude.